A technical writer is reorganizing the Postman material that accompanies his company's API guide. The folders no longer match the chapters, and he asks a teammate whether Claude could be given the means to work on them.

It can, through the Postman connector listed in the Claude marketplace. Four of the connector's tools deal with Postman folders: createFolder, updateFolder, deleteFolder and getFolder. For the writer, that means a tool for making a folder for a new chapter, one for changing an existing folder, one for removing a folder that is obsolete, and one for retrieving a folder. The folder set is slightly smaller than the sets for collections and environments, which have five tools each, including getAllCollections and getAllEnvironments. The listing shows no "getAll" tool for folders.